**Checking a deployment target before dropping the full history**

Before changing an agent so that it stops re-uploading its whole conversation on every Messages API call, confirm where the agent reaches Claude. Microsoft Foundry qualifies. So do Claude Models on Google Cloud (Anthropic managed), Claude Platform on AWS, and the Claude API itself. On these four, the server can keep the conversation for a short time and rebuild it before calling the model. The feature that does so is message threads, available through the Messages API and in beta on all four platforms.